A daily active user count pulled on Tuesday can differ by a few percent when the same day is pulled again later that week, because recent Claude Enterprise activity data may still be revised. The data also trails the present, usually by one day, though this depends on the query. Asking for too recent a date produces an error that states which day is the latest one available. This timing applies to the Claude API's Get Activity Summaries endpoint at `/v1/organizations/analytics/summaries`, which needs an API key with the `read:analytics` scope.